A user message can sit in a queue before it executes, and an application built on the Claude Agent SDK for TypeScript may want to withdraw it during that wait, for instance when the user changes their mind. Version 0.2.76 introduced a way to drop such a message by its UUID before execution. The control subtype for this is `cancel_async_message`.